**We have a custom retention period on Claude Enterprise. Could it wipe out old projects we moved over from standalone Claude Design, even though they were made long ago?**

It can delete them, but their age before the move doesn't count. A custom retention period set on an Enterprise plan can cover artifacts, including projects and design systems moved from standalone Claude Design. An artifact can be permanently deleted if nobody opens it for that period. For a moved project or design system, the period starts on the day of the move, and it restarts when someone opens or edits the artifact. A moved project that nobody touches for the full period after the move is the one at risk.